# Glossary: the paging vocabulary of `GET /v1/sessions`

These terms describe how Claude Managed Agents (beta) hands back a list of sessions.

**Page.** One slice of the results. The endpoint `GET /v1/sessions` is paginated, so a single response is not the full set of sessions.

**`limit`.** The query parameter that decides how many sessions fit on a page. It is free to change from one request to the next during a traversal.

**`page`.** The request parameter that accepts a cursor. Forward and backward movement both go through it.

**`next_page`.** A cursor in each response that points to the following page. Its value is `null` once no results remain, which is the signal to stop.

**`prev_page`.** A cursor that points to the page before the current one. It is `null` on the first page.

**Cursor.** An opaque value, so a client passes it back as received. It encodes the `order` of the request that produced it.

**`order`.** The sort direction by creation time, either `asc` or `desc`. A request that omits it gets `desc`, meaning newest first. A cursor sent with an `order` other than the one it encodes produces a 400 error.

**`created_at` filter.** A filter on creation time. Changing it between requests returns a 400 error when the new value excludes the position that the cursor marks.

**Remaining filters.** Apart from the `order` and `created_at` cases above, query parameters, including the other filters, may differ between paginated requests.